A new engineer inherits a language tutoring app whose configuration mentions Claude Sonnet 4.6, Claude Sonnet 4.5 and Claude Haiku 4.5. Before changing anything, he wants to read what Anthropic has published in depth about each one.

The documents to open are system cards, Anthropic's detailed documentation of Claude models. Each of the three models has an individual card:

- Claude Sonnet 4.6: https://www.anthropic.com/claude-sonnet-4-6-system-card
- Claude Sonnet 4.5: https://www.anthropic.com/claude-sonnet-4-5-system-card
- Claude Haiku 4.5: https://www.anthropic.com/claude-haiku-4-5-system-card

Claude Sonnet 4.5 and Claude Haiku 4.5 carry the same version number, yet they are covered in two documents. The two Sonnet versions are likewise kept apart. He can open the links directly or pick the three entries from the Model cards page of the Claude Platform documentation.